**Google Cloud Storage buckets: the step before a move**

Google Cloud Storage can serve as customer-owned storage for Claude workspaces on Enterprise Frontier Safeguards (EFS), a beta feature. An organization on this bucket type that wants a different bucket starts with a conversation, not with configuration: talk to your Anthropic account team before making the move. The reason is that Anthropic limits the number of buckets.